Ordinary work can continue during a litigation hold, so recipients may keep talking with colleagues about the business subject matter as their jobs require. Three topics are off limits: the legal notice itself, the litigation and legal strategy. A recipient who wants to pass the notice to direct reports or to IT must first coordinate with the named legal contact. These rules appear in the default notice template of the legal-hold skill in Anthropic's litigation-legal plugin, published in the claude-for-legal repository.